**Troubleshooting: setting up dynamic workflows in Claude Managed Agents**

These entries cover Claude Managed Agents (beta) with dynamic workflows, the feature that lets an agent write a workflow and start a run of many agents. A roster is the set of agents that a coordinator can delegate to, and `workflows.predefined_agents` lists agents that a run can use.

**The update that turns workflows on isn't accepted.** Look at the agent's custom tools. If one has a name of the form `ant__...`, the agent accepts only an update that sends `tools` with no `ant__` name in it. Rename or remove the tool, and send the corrected `tools` in the same `agents.update()` call that enables workflows.

**Creating a session returns a 400, yet older sessions still work.** An `ant__...` custom tool name also blocks new sessions, and it can sit in three places: on the session's agent after any overrides are applied, on an agent in its roster, or on an agent in `workflows.predefined_agents`. Check all three. Sessions that already exist aren't affected and go on running.

**An agent can't be added to a roster or to `workflows.predefined_agents`.** Check whether that agent has `multiagent` set. An agent with a `multiagent` block of either type can't be rostered by another agent or listed for another agent's workflows. Use an agent without that block as the worker.

**Workflows were enabled, but an open session behaves as before.** The setting is copied into a session when the session is created, and later changes to the agent don't reach it. Create a new session to use the new setting.